**Q: I was about to write `max_tokens: 1024` in my PHP call to Claude. Is snake_case the right style for the arguments?**

Use camelCase. In the Anthropic SDK for PHP, you send a message to Claude with `$client->messages->create(...)`, and the token argument is named `maxTokens`. It is passed as a PHP named argument, together with `messages` and `model`:

```php
<?php

use Anthropic\Client;
use Anthropic\Messages\Model;

$client = new Client(apiKey: getenv('ANTHROPIC_API_KEY') ?: 'my-anthropic-api-key');

$message = $client->messages->create(
  maxTokens: 1024,
  messages: [['role' => 'user', 'content' => 'Hello, Claude']],
  model: Model::CLAUDE_OPUS_5_6,
);
```

Each value is labeled with `name: value` syntax directly in the method call. `messages` carries what you send to Claude, and `model` selects the model, here through the constant `Model::CLAUDE_OPUS_5_6`.